A solar-panel installer uses Claude Platform for its quote-writing tool and Claude Enterprise for office staff. A developer drawing a data diagram colors every storage box green, meaning "locked with our key," and reuses the same picture for both products.

That diagram overstates what customer-managed encryption keys (CMEK) do. With CMEK, Anthropic takes a key that the customer holds in AWS KMS, Google Cloud KMS, or Azure Key Vault and encrypts certain data at rest with it. Other data can remain under Anthropic's own key. Where the line falls is determined by the product, so the split on Claude Platform cannot be assumed to match the split on Claude Enterprise. The developer needs two diagrams, each built by checking CMEK coverage for that product, with a second color for data that stays under Anthropic's key.